**Why do the stricter Claude Desktop on 3P profiles list two workspace folders?**

The Restricted and Locked down security profiles for Claude Desktop on third-party (3P), which are example sets of configuration keys for administrators, give `allowedWorkspaceFolders` the same value:

```json
[{"path":"~/Documents/Claude"},{"path":"~/Claude/Projects"}]
```

The second entry matters because `~/Claude/Projects` is where Claude Desktop keeps project files by default. Allowing that path lets projects use their default location. When you adapt either profile, keep that entry: if the list holds only `~/Documents/Claude`, Claude Desktop 20.24353.0 or later keeps project files in the Documents folder, which a personal iCloud or OneDrive account can sync.